The `tools` parameter of `client.beta.messages.create` receives a browser toolset driver differently in each Anthropic SDK when no tool runner is involved. A driver is your subclass of `BetaAbstractBrowserToolset20260801` (beta), and `browser` below is an instance of it. Python accepts that instance as it is. TypeScript takes the value returned by `browser.toJSON()`.

```python
response = client.beta.messages.create(
    model="claude-opus-5-6",
    max_tokens=1024,
    tools=[browser],
    messages=messages,
)
```

```typescript
const response = await client.beta.messages.create({
  model: "claude-opus-5-6",
  max_tokens: 1024,
  tools: [browser.toJSON()],
  messages
});
```